**Questions and Answers: Claude in Palo Alto Networks' Engineering Work**

These answers come from the Claude Platform customer case study of Palo Alto Networks, which uses Claude on Google Cloud and names Claude 3.5 Haiku and Claude 3.5 Sonnet as the models it employed.

*How much faster did feature work become?*
Palo Alto Networks achieved a 20-30% increase in feature development velocity, according to the case study.

*What did experienced developers get from Claude?*
They gained a pair programmer that is always available. The case study says Claude assisted them with complex debugging and architectural decisions, and gave instant feedback on code quality and performance optimization.

*Was Claude used outside the developer's editor?*
Yes. The company was pioneering an AI post-processing system that works in CI/CD (continuous integration and continuous delivery) to improve code quality and security. It generates unit tests, adds comments that make code more readable and improves variable names, all automatically and while maintaining the company's rigorous security standards.

*What is a GSU, and why did it matter?*
GSU stands for Generative Service Units, a unit of measurement on Google Cloud. Gunjan Patel, Director of Engineering at Palo Alto Networks, said: "Google has nailed the unit measurement with GSU (Generative Service Units). They're granular, usage-based, with flexible commitment periods and pricing structures." The case study says that GSUs, combined with provisioned throughput capabilities, enabled the company to scale its AI implementation efficiently.